**Q: My skills page in Claude is split into sections. What's the difference between them?**

On Team and Enterprise plans, the list in Customize > Skills has three sections, sorted by where each skill came from.

- **Personal skills** are the ones you created or uploaded yourself.
- **Shared with you** holds skills that colleagues shared with you directly. They stay off until you find them in this section and toggle them on.
- **Organization skills** are skills published to your organization and skills your owner has provisioned, meaning supplied to all users. You install these from the directory rather than enabling them from the list.